A conference organizer wants live subtitles under each speaker and a saved transcript that holds only finished text. Her developer has to tell provisional lines from final ones, and captions from translations.

The Zoom Video SDK for Web fires the live transcription event `caption-message` when transcription text is received. The boolean `done` settles the first question: it is true for final text and false for interim text. The `source` field settles the second, with the value `'caption'` or `'translation'`. The payload also has `msgId`, `text`, `userId`, `displayName`, `language` and `timestamp`.

```typescript
client.on('caption-message', (payload: {
  msgId: string;
  text: string;
  userId: number;
  displayName: string;
  source: 'caption' | 'translation';
  language: string;
  done: boolean;  // true = final, false = interim
  timestamp: number;
}) => {
  if (payload.done) console.log(payload.displayName, payload.text);
});
```

The partner-built Zoom plugin for Claude documents this event.